Consider a team with two MCP servers, both within the limits for MCP servers. One speaks Streamable HTTP and requires OAuth. The other requires OAuth too but uses a different transport. The first can be added as a connector through the tunnel and the second can't until it moves to Streamable HTTP. Transport, OAuth and limits together are the server prerequisites for an MCP tunnel in Claude Enterprise.